Conflicting mid-conversation system messages are settled by order in the Claude Messages API: the entry nearer the end of `messages` takes precedence. These messages are entries with `role: "system"`, accepted on supported models such as Claude Opus 5.6. In this history, the spaces instruction is the one in force:

```json
[
  {"role": "user", "content": "Write a config loader."},
  {"role": "system", "content": "Indent code with tabs."},
  {"role": "assistant", "content": "Here is the loader, indented with tabs."},
  {"role": "user", "content": "Add a validation step."},
  {"role": "system", "content": "Indent code with four spaces."}
]
```